`/effort status`, run at the Claude Code prompt, reports whether an effort level is being sent. The output `Effort level: auto` means Claude Code sends none. The output `Effort level: auto (currently <level>)` means a level is still going out. Older versions were misleading here: before v2.1.304, the command printed `Effort level: auto (currently high)` even when no level was sent.